Public records, a direct agreement and internal use are what a Claude Platform vendor looks at when deciding whom to refer to Anthropic for zero data retention (ZDR). Anthropic must be able to verify the customer as an established company from those records. The agreement must be directly with the vendor, and the vendor's product must serve the customer's own internal business. The customer should also need ZDR. One group is excluded from this application: companies that purchase API access from the vendor, whose user profile is `passthrough`.